Customers of a wine merchant's Claude connector ask to see their orders and land on a consent screen requesting far more permissions than that. Ines, the developer, never intended to ask for so much.

Her MCP server uses lazy authentication, refusing protected tool calls with a `401` and a `WWW-Authenticate` header, but the header has no `scope` parameter. That optional parameter names the minimum scopes the protected tools need and tells Claude which scopes to request during authorization. When it is omitted, Claude requests every scope that the protected resource metadata advertises in `scopes_supported`, plus `offline_access` if the authorization server metadata lists it, which can produce an over-broad consent prompt. Adding the parameter narrows the request:

```http
WWW-Authenticate: Bearer error="invalid_token", error_description="Authentication required for this tool", resource_metadata="https://example.com/.well-known/oauth-protected-resource/mcp", scope="orders:read"
```